**Change request: take the agent token signing key off the server's disk**

*System:* a self-hosted Claude Managed Agents server with agent identity, the feature that signs tokens for agents.

*Current state.* The PEM private key that signs tokens is a file whose path is in `agent_identity.key_file` (`CMA_AGENT_IDENTITY__KEY_FILE`).

*Alternatives.*

| Option | Settings | Value |
| --- | --- | --- |
| Secret manager | `agent_identity.key_secret` (`CMA_AGENT_IDENTITY__KEY_SECRET`) | The name of the secret with the PEM private key, written without `secret_store.prefix` |
| AWS | `agent_identity.kms_key.provider` set to `aws_kms`, plus `agent_identity.kms_key.key` | The key's ARN |
| Google Cloud | `agent_identity.kms_key.provider` set to `gcp_kms`, plus `agent_identity.kms_key.key` | The resource name of one key version |

The variables for the key management service options are `CMA_AGENT_IDENTITY__KMS_KEY__PROVIDER` and `CMA_AGENT_IDENTITY__KMS_KEY__KEY`. Naming a provider makes the `key` setting mandatory.

*Constraint.* The server takes exactly one of `key_file`, `key_secret`, and `kms_key`. Whichever option is approved, `key_file` is removed in the same edit.

*If the signing key itself changes.* That is a rotation, and the published key set is affected:

- Extra PEM public keys go in `agent_identity.published_key_files`. The entry publishes a key and doesn't cause the server to sign with it.
- The list has to be given to `export-issuer`, and the files that it produces have to be published again. Until then, the web host doesn't have the list.
- Each URL that serves our keys needs the new key set.

*Open question for the reviewer.* Where is the key set hosted? The issuer's discovery document gives `<issuer>/.well-known/jwks.json` unless `agent_identity.jwks_uri` (`CMA_AGENT_IDENTITY__JWKS_URI`) says otherwise. That override is meant only for a key set hosted somewhere other than under the issuer URL. If we set it, `export-issuer` must receive the same value.